At an engineering consultancy, Windows machines run only the software that IT has approved, enforced through AppLocker policies. Mei, a systems administrator there, deployed the Claude package to a test group, and it isn't working on those machines.

AppLocker is a likely cause. Claude Desktop for Windows is deployed as an MSIX package, and by default packaged apps may be restricted by AppLocker policies.

Mei can resolve this in either of two ways. She can make sure the AppLocker rules allow MSIX packages, or she can add Claude Desktop to the allowed applications list. Both options alter what the organization permits on its devices, so she should consult the organization's security policies before making changes.